A dashboard for a legacy Priority Tier commitment on the Claude API might show 6000 of 10000 output tokens remaining and a reset at `2025-01-12T23:12:21Z`. Those values arrive in response headers, provided the request uses `service_tier="auto"` and the model has a Priority Tier commitment, which only existing holders have. For output, read `anthropic-priority-output-tokens-limit`, `anthropic-priority-output-tokens-remaining` and `anthropic-priority-output-tokens-reset`. For input, read `anthropic-priority-input-tokens-limit`, `anthropic-priority-input-tokens-remaining` and `anthropic-priority-input-tokens-reset`, the last holding a timestamp like `2025-01-12T23:11:59Z`.